**Which event shows an account being connected to our org in the Verification Portal?**

That's `verification_portal_account_linked` in the Compliance API feed (`GET /v1/compliance/activities`). It records that an account was linked to the organization in the Verification Portal.

The string field `account_id` identifies the linked account. It holds an AWS account ID, a Google Cloud project number, or a user profile ID such as "uprof_01HX...". To tell which kind you have, read `account_type`, which is `"aws_account"`, `"google_cloud_project"`, `"user_profile"` or `"unspecified"`. More values may be added over time, so don't reject unknown ones. The activity also includes `actor`. The reverse operation has its own type, `verification_portal_account_unlinked`.